`bridge.claudeusercontent.com`, the WebSocket bridge for work across apps in the Claude for M365 add-in, should share a proxy egress with `claude.ai` and `api.anthropic.com` when the organization has IP allowlisting enabled for Claude. Placing it in the same Zscaler app segment or Netskope steering policy is one way to do this. If that routing is impossible, the organization can add the egress address its proxy uses for the domain to its Claude IP allowlist, but only if the address is dedicated to the organization. A shared egress range also admits the proxy vendor's other customers.